**Our internal service trusts values forwarded from session metadata. Who can set them?**

*Self-hosted Claude Managed Agents, single sign-on enabled, metadata forwarded in request headers.*

The two non-administrator roles differ on exactly this point. When the server forwards session metadata to other services, whether in request headers or in agent tokens, a caller with the `developer` role may put any value in the forwarded keys. A caller with the `user` role who sets one of those keys is refused with a `403` error.

Since your service relies on what arrives, assign `developer` only to people you trust to choose those values, and map everyone else to `user`. They lose no resource access, because the two roles are otherwise equal.